# Troubleshooting: an Agent SDK run finishes without an MCP server's tools

**Symptom.** An agent built with the Claude Agent SDK (TypeScript or Python) runs to the end, but it never uses the tools of an MCP (Model Context Protocol) server that requires authorization.

**Why the run did not stop.** If the server sends an authorization challenge while Claude Code holds no token for it, the SDK marks the server `needs-auth` or `failed` and lets the agent continue with that server's tools absent.

**Find the real status.** The system init message has an `mcp_servers` array, but the entry for this server may still read `pending` at the moment the message is emitted. To learn whether credentials are the problem, poll `mcpServerStatus()` in the TypeScript SDK or `get_mcp_status()` in the Python SDK.

**If the status is `needs-auth`.** Claude Code could not find a usable sign-in for the server. Either add a token to the server's `headers`, or open an interactive Claude Code session on the same machine and sign in there before you start the run.

**If the status is `failed`.** Read the `error` field in the server's `McpServerStatus` entry. Text that begins with `Couldn't read the stored credentials` or with `A request to MCP server` means that Claude Code was unable to read its credential store.

**On a Mac with an older version.** Before Claude Code v2.1.307, a locked login keychain produced `needs-auth` instead of `failed`. On those versions, `needs-auth` on a Mac may point to the locked keychain.